The security team at a bank wrote a skill for its own testing work, and the app's automated check keeps stopping it. Their administrator, Sunita, believes that it is legitimate and wants to let this one skill through.

Skill scanning in Claude Desktop on third-party (3P) has an exception route in Claude Desktop 20.24353.0 or later. An administrator can allow a blocked skill or plugin if its page has the **Copy fingerprint for your admin** button. Sunita follows this order:

1. Read the skill's files first.
2. Have the user click **Copy fingerprint for your admin**.
3. Add the fingerprint to `skillScanningAllowedFingerprints`.

If an earlier version of Claude Desktop blocked the skill or plugin, the user must upload it again first. Turning scanning off is not a substitute, because that doesn't unblock a skill or plugin.